`onStartSend`, `onStopSend` and `onUninitialized` manage the sending thread and the sender in the Zoom plugin's Send Raw Video example for the Zoom Video SDK on Windows. `onStartSend` sets `m_sending`, a `std::atomic<bool>`, and launches a `std::thread` that runs `SendLoop`. `onStopSend` clears the flag and joins the thread, and the destructor does the same. `onUninitialized` sets the stored `IZoomVideoSDKVideoSender` pointer to `nullptr`.

```cpp
void VideoSource::onStartSend() {
    m_sending = true;
    m_sendThread = std::thread(&VideoSource::SendLoop, this);
}

void VideoSource::onStopSend() {
    m_sending = false;
    if (m_sendThread.joinable()) {
        m_sendThread.join();
    }
}

void VideoSource::onUninitialized() {
    m_sender = nullptr;
}
```